**We chose our subagents deliberately: cheaper models, narrow tools. If I migrate from `coordinator` to `multiagent_20261001`, will the agent still stick to them?**

Only if you say so. In Claude Managed Agents (beta), the older `coordinator` type delegated just to its listed agents. On `multiagent_20261001`, `subagents.inline_agents` is on by default and lets the agent delegate to agents it defines itself. Set it to `{"type": "disabled"}` to keep the old behavior.

Dynamic workflows (background runs of many agents in phases) have their own list and don't use the roster. When they're on, disable `workflows.inline_agents` too and list the same agents in `workflows.predefined_agents`. In Python:

```python
multiagent={
    "type": "multiagent_20261001",
    "subagents": {"type": "enabled", "predefined_agents": [reviewer.id],
                  "inline_agents": {"type": "disabled"}},
    "workflows": {"type": "enabled", "predefined_agents": [reviewer.id],
                  "inline_agents": {"type": "disabled"}},
}
```